**Q: I've had background commands from Claude Code keep running after I quit in fullscreen mode. Do I still need to hunt them down by hand?**

Claude Code 2.1.300 (October 14, 2026) addressed this. Previously, background commands could be left running after exit in fullscreen mode. The release changed exit so that any background command still running 1.5 seconds after being asked to stop is force-killed. Commands are asked to stop first, and the force-kill applies only to those that haven't ended within those 1.5 seconds. A background process that needs longer than that to shut down will be killed rather than left running.